**Q: Can I have two Claude Code plugin marketplaces that are both called `team-plugins`? One is my coworker's, one is mine.**

Not at the same time. Claude Code registers one marketplace per `name` for each user, so a single user can't have two identically named marketplaces registered at once. The `name` in question is the required top-level identifier in `marketplace.json`, the file that defines a marketplace. It's also what you type after `@` in a plugin id such as `my-plugin@team-plugins` when you install a plugin. To have both registered together, one of the two marketplaces needs a different `name` in its `marketplace.json`.